Arjun is writing an internal script that manages developer allowances. His London office budgets in pounds, his first attempt to send that currency came back as a `400`, and he isn't sure how to parse the failure.

The Claude apps gateway admin API follows the conventions of Anthropic's Admin API. Cap amounts are whole-number strings of USD cents, so $500 is `"50000"`, and `POST` rejects any other `currency` with `400`. Arjun converts to US dollars before sending. Errors use this envelope:

```text
{type: "error", error: {type, message}, request_id}
```

His script reads `error.type` and `error.message` to report what went wrong. Admin responses carry a `request-id` header whether they succeed or fail, and error bodies repeat the value as `request_id`. Logging the header gives him an identifier for successful and failed calls alike.